**`compliance_keys_disabled` (setting update type)**

`compliance_keys_disabled` is one of the entry types in the `updates` array of a `parent_organization_settings_updated` activity, which the Claude API lists at `GET /v1/compliance/activities`. It records a change to the parent organization setting that stops the parent's owners and admins from creating API keys with compliance access. The setting has two limits: existing keys aren't affected, and neither are the keys of the parent's organizations. `current_value` and `previous_value` are optional booleans or null.

```json
{
  "type": "compliance_keys_disabled",
  "current_value": true,
  "previous_value": false
}
```